Librarians at a town library use an agent on the Claude API to merge duplicate catalog records. It looks up entries and edits them through tool calls, meaning requests from Claude to run an action such as a record lookup. The work gets done, but staff open the raw logs afterward to learn which records changed.

Claude's latest models are less verbose than previous ones. They might skip a verbal summary after a tool call and move straight to the next action. For more visibility into the work, ask for the summary in the prompt. In Python, with Claude Opus 5.6:

```python
client = anthropic.Anthropic()

message = client.messages.create(
    model="claude-opus-5-6",
    max_tokens=1024,
    system="After completing a task that involves tool use, provide a quick summary of the work you've done.",
    messages=[
        {"role": "user", "content": "Merge the duplicate records for this title."}
    ],
)
```

The tool definitions are omitted here. Some models differ from these defaults, so consult the guide for the specific model in use.